Hannah, a recruiter, has just told Claude Cowork that she wants a reusable playbook for her candidate shortlists. Claude replied with questions, and she is tempted to answer "make them professional" and move on.

She is building a skill, a folder of files that teaches Claude how to do one kind of work, and those questions shape it. Claude asks about four things: what the skill should do, when it should trigger, what good output looks like, and which resources it should use to inform the skill.

Her answers should be as specific as she can make them. That means pointing Claude at real examples of the work, real templates and real prior outputs. For Hannah, that is the shortlist template her team actually uses and two or three shortlists that hiring managers liked.